# Design note: why we are going append-only rather than leaving `drop_block` on

**Context.** Our assistant runs on `claude-haiku-5-5` through the Claude API. It changes earlier content on every turn, and requests fail with the 400 error that a `thinking` block is "bound to a different conversation". This model has preserved thinking, whose prefix check invalidates a thinking block when content before it changes.

**Option considered.** We could permanently set `thinking.block_binding.prefix_mismatch_behavior` to `"drop_block"` (beta header `thinking-binding-controls-2026-08-01`) so that the API discards invalid blocks.

**Why it is rejected.** After a single change, the setting discards only the old blocks on each request and keeps those produced afterward. Our change recurs, so every turn would forfeit the thinking of earlier turns and pay the added cost again. The setting is intended for existing conversations that hold a change under repair and for planned drops, such as one following our own summary. It is not meant to hide a change that code keeps making.

**Decision.** The integration becomes append-only:

1. Find where the change is made. We run `claude update`, then `/claude-api preserved-thinking-migration` in Claude Code within the repository.
2. Replace the change with an update sent at the end of the conversation, which keeps new conversations from inheriting the error.
3. Give each running conversation the same `system` and `tools` as its last successful request.

**Transition.** Affected conversations get `"drop_block"` while the fix is in progress. Before relying on it, we run evals on our own workload. A conversation can stop sending the setting once the invalid blocks are gone from its history.